Channel managers in Claude Tag get more from the **Configure** link than ordinary channel members do. That link appears in the footer of any Claude reply in a Slack channel. Beyond the channel's instructions and its setting for replying without an @-mention, a channel manager can use it to set the channel's default model, repositories, connections, and plugins. This ability covers only the channels the manager is assigned to.